**Q: Comparing the curl calls for updating a telemetry destination across platforms, I see the AWS one names a workspace and the others don't. How is it passed, and is that difference real?**

It's real. When Anthropic's example calls the beta Update a Telemetry Destination operation on Claude Platform on AWS, it identifies the workspace with a request header:

```bash
-H "anthropic-workspace-id: $ANTHROPIC_AWS_WORKSPACE_ID"
```

Neither the direct Claude API example (`api.anthropic.com`) nor the Google Cloud (Anthropic managed) example sends `anthropic-workspace-id`. If you adapt one of those two commands for AWS, add this line along with the SigV4 signing options.

Keep the header separate in your mind from the `workspaces` body parameter. That parameter sets the destination's workspace scope, meaning which workspaces' OpenTelemetry spans go to the destination's OTLP/HTTP endpoint.